**Q: Could someone paste a working curl command for adding a user to an RBAC group with the Claude API? I'd like to try it from a terminal before writing any code.**

Here is the Add RBAC Group Member call:

```bash
curl https://api.anthropic.com/v1/organizations/rbac_groups/$RBAC_GROUP_ID/members \
    -H 'Content-Type: application/json' \
    -H 'anthropic-version: 2026-10-21' \
    -H "Authorization: Bearer $ANTHROPIC_API_KEY" \
    -d '{
          "user_id": "user_01WxYzAbCdEfGhJkMnPqRsTu"
        }'
```

Set `RBAC_GROUP_ID` to the group's ID and `ANTHROPIC_API_KEY` to your key, then swap in the ID of the User you want to add. The key travels in an `Authorization: Bearer` header, and `anthropic-version` is optional. It works only for Claude Enterprise organizations, and not for groups provisioned by an identity provider (source type `"scim"`).